Moving from one Claude plan to another leaves your username with you, and a profile that was public remains public. What changes on Pro or Max is control over artifacts: taking them off the profile page still works, while adding new ones and updating existing ones doesn't. Setting up a Claude profile in the first place isn't possible on Free, Pro, or Max. Creating one, during the beta, requires an Ultra plan.